"Log in" in the Claude for Microsoft 365 add-in starts sign-in to an organization managed from the Enterprise Admin Console. The add-in displays a code and a browser page opens; if none opens, the member selects "Continue in browser". On that page, the member uses their work email if asked to sign in to Claude. When the page shows the add-in's code, or asks for it to be entered, the member selects "Connect". A different code means closing the page and telling the admin. If asked for an organization, the member picks theirs, which shows "Enterprise 3P" under its name.